**`refreshIntervalMs: 300000` and `timeoutMs: 5000` in a `policyHelper` object**

In Claude Code's `managed-settings.json`, setting `refreshIntervalMs` to `300000` inside `policyHelper` re-runs the helper executable every five minutes. The helper is the program that computes managed settings, and `path` tells Claude Code where it is.

```json
{
  "policyHelper": {
    "path": "/usr/local/bin/claude-policy",
    "refreshIntervalMs": 300000
  }
}
```

Adding `"timeoutMs": 5000` to the same object gives the helper a 5-second timeout. Both numbers are in milliseconds.